**Stopping developer proxy ports from bypassing managed domains**

A developer who points Claude Code's Bash sandbox at their own proxy port can send traffic that never meets the organization's managed lists of allowed and denied domains. Administrators close that gap with one managed setting, which prevents developers from changing the sandbox keys `network.httpProxyPort`, `network.socksProxyPort` and `network.allowedDomains`, along with `WebFetch(domain:...)` allow rules. That setting is `allowManagedDomainsOnly`, placed under `sandbox.network` with the value `true`:

```json
{
  "sandbox": {
    "network": { "allowManagedDomainsOnly": true }
  }
}
```